**Is there a Claude plugin that handles several ad platforms at once? I'm tired of jumping between dashboards.**

Windsor.ai for Paid Media is one such plugin, listed in the Claude marketplace on claude.com. It lets you create, manage and report on ad campaigns from a single chat. The platforms it covers are Google Ads, Meta Ads (Facebook and Instagram), TikTok Ads, LinkedIn Ads, Microsoft Ads (Bing) and Amazon Ads, so it spans both PPC (pay-per-click) and paid social advertising. What it can change differs by platform: the listing names many actions for Google Ads and Meta Ads, including campaign creation, and shorter sets of actions for the other four.